**`container.skills`: entry format**

`container.skills` is the list in a Claude Messages API request that selects which Agent Skills are present in the execution container. Agent Skills are bundles of instructions and files for specific tasks. An entry for an Anthropic pre-built skill has three fields: `type` set to `"anthropic"`, `skill_id` set to the skill's ID, and `version` set to `"latest"`. Every request that uses skills has to include the parameter, together with the code execution tool.

```python
container={"skills": [{"type": "anthropic", "skill_id": "<id>", "version": "latest"}]}
```